**I called `$client->messages->create(...)` in the Anthropic PHP SDK and expected `$message->content` to be a string I could echo. How do I get Claude's actual words?**

`$message->content` holds content blocks, and the words are on the text block's `text` property. Search the blocks for the one that is an instance of `\Anthropic\Messages\TextBlock`, then print it:

```php
$textBlock = array_find($message->content, static fn ($block): bool => $block instanceof \Anthropic\Messages\TextBlock);
echo $textBlock?->text;
```

Here `$message` is the value that `create` returned from the Claude API. Matching on the class means you don't depend on the text block's position. The null-safe operator `?->` covers the case where no text block was found and `$textBlock` is `null`.